A technical lead at a nonprofit is planning a link between the donor database and QuickBooks, but he doesn't yet know which part of the interface to call or what that call looks like. The Intuit Developer plugin in the Claude marketplace covers API discovery and endpoint details in its onboarding flow; an endpoint is a specific address that an API request goes to. Two of its 12 listed tools are QuickBooks API tools:

```
Intuit_quickbooks_api_search
Intuit_quickbooks_api_describe
```

One is named for searching and the other for describing, which mirrors his two questions. They are the only tools in the list that begin with `Intuit_quickbooks_api_`; the remaining ten begin with `Intuit_developer_`. The plugin is meant for developer onboarding and API setup, not for managing QuickBooks business workflows.